Copying IDs between two nearly identical Claude configurations seemed harmless to a developer at a surveying firm. He built a request path from the first configuration's ID and the second one's stored login, and got a `404` although both IDs are real.

In the Claude Tag API (beta, Claude Enterprise organizations only), credentials and domain entries are held by a Claude Tag Bundle. A Bundle credential's `id` starts with `apc_` and fills `{credential_id}` in paths. A domain entry's `id` starts with `apr_` and fills `{domain_id}`. The prefixes differ by a single letter, so they are easy to swap.

A valid ID of either kind returns `404` when the Bundle named in the path doesn't hold it. His fix is to put the `capp_` ID of the Bundle that holds the credential in `{bundle_id}`.